Seeding a conversation with sample reasoning, typed out as if Claude had thought it, doesn't work on the Claude API. Thinking blocks can't be authored by the developer, and the block to send back is the one from a response. The same holds for code that copies a real block into a new object and leaves its signature behind. A block rebuilt that way is rejected with the 400 error `messages.{i}.content.{j}.thinking.signature: Field required`.